The Code Review Plugin in Anthropic's claude-plugins-official repository integrates with GitHub through `gh`, the GitHub CLI. Its README lists four uses of the tool: viewing pull request details and diffs, fetching repository data, reading git blame and history, and posting review comments. Having `gh` installed and authenticated is one of the plugin's requirements.